**Connecting Python code to Claude on Amazon Bedrock**

To reach Claude on Amazon Bedrock from a Python program, you need one library and one client object. The library is boto3:

```
pip install boto3
```

Once it is installed and your AWS credentials are in place, ask boto3 for a client for the Bedrock runtime service, whose service name is `bedrock-runtime`. This example connects to the us-west-2 region:

```python
import boto3

client = boto3.client("bedrock-runtime", region_name="us-west-2")
```

The resulting object is the Bedrock Runtime client.